A school office manager named Ruth wants one place in Claude for all her work: newsletters, supply budgets, field trip forms and staff rotas. She has forty files ready and is about to upload the lot.

Projects in the Claude app are the right feature, since each one is a workspace with its own chats, instructions and uploaded reference documents. The best practice, though, is to start focused and then expand. Ruth should begin with a specific use case instead of building one project for everything. She might click "+ New Project", name it "Parent Newsletter", and add only past issues and the school's style guide. She loses nothing by starting small, because more content can always be added later with "Add" or "+" under "Context" or "Files".